Not every part of a Claude API request gets equal protection for protected health information (PHI) under HIPAA readiness. Prompts and responses are safeguarded, while JSON schemas that have been compiled into grammars are held in a cache apart from message content and lack the same PHI protections. That compilation and separate caching take place when a request uses structured outputs or a tool that sets `strict: true`.